**Q: I couldn't find a rollback call on Grafana's Dashboard Versions docs page, so I assume the API can't restore an older dashboard version?**

It can. The grafana-api skill reference in Anthropic's claude-tag-plugins repository lists a restore endpoint and notes that it is present in Grafana source but not on the public Dashboard Versions docs page. The body names the version to restore:

```
POST /api/dashboards/uid/{uid}/restore
{"version": N}
```

To choose `N`, read the version history with `GET /api/dashboards/uid/{uid}/versions`, which takes the params `limit` and `start`. The full JSON of one specific version comes from `GET /api/dashboards/uid/{uid}/versions/{ver}`, so you can inspect a version before restoring it.